**Live answers only for a hotel booking chat**

A hotel chain's booking chat should answer guests live and never submit bulk jobs. It calls Claude Platform on AWS, the Anthropic-operated platform reached through an AWS account, using SigV4 signing. An IAM policy enforces the rule by allowing real-time inference on workspaces, granting the two required STS actions, and denying batch actions.

```json
{
  "Version": "2012-10-17",
  "Statement": [
    {
      "Effect": "Allow",
      "Action": [
        "aws-external-anthropic:CreateInference",
        "aws-external-anthropic:CountTokens",
        "aws-external-anthropic:GetModel",
        "aws-external-anthropic:ListModels",
        "aws-external-anthropic:GetWorkspace"
      ],
      "Resource": "arn:aws:aws-external-anthropic:*:*:workspace/*"
    },
    {
      "Effect": "Allow",
      "Action": ["aws-external-anthropic:ListWorkspaces", "sts:TagGetWebIdentityToken"],
      "Resource": "*"
    },
    {
      "Effect": "Allow",
      "Action": "sts:GetWebIdentityToken",
      "Resource": "*",
      "Condition": {
        "ForAnyValue:StringEquals": {
          "sts:IdentityTokenAudience": [
            "https://api.anthropic.com",
            "https://platform.claude.com"
          ]
        },
        "StringEquals": {
          "aws:CalledViaLast": "aws-external-anthropic.amazonaws.com"
        }
      }
    },
    {
      "Effect": "Deny",
      "Action": [
        "aws-external-anthropic:CreateBatchInference",
        "aws-external-anthropic:GetBatchInference",
        "aws-external-anthropic:ListBatchInferences"
      ],
      "Resource": "*"
    }
  ]
}
```

The condition limits token requests to gateway calls for Anthropic's audiences. A principal using an API key would also need `aws-external-anthropic:CallWithBearerToken` in the statement holding `ListWorkspaces`.